`CreateSkillResponse` and `GetSkillResponse` are response types from the `skills-2025-10-02` beta of the Claude Skills API, where each operation on an Agent Skill has a type of its own. They are not the types of the current API. Once requests go out without the beta header, responses use four types instead: `Skill`, `SkillVersion`, `DeletedSkill` and `DeletedSkillVersion`. Update any code that names the per-operation types when you migrate.